A shipping company's queue worker declines some employee appeals for more Claude usage. Now and then the connection drops before a response arrives, and the developer is unsure whether sending the call again is safe, especially when a manager might have said yes in the meantime.

The deny endpoint of the Spend Limits API, `POST /v1/organizations/spend_limit_increase_requests/{id}/deny`, separates these cases. It is idempotent on `denied`, meaning a repeat has no further effect: denying a request that is already denied returns 200 with the existing resource. Denying a request that is already `approved` is rejected.

The worker can therefore retry after a timeout and treat a 200 as done. A rejection for an approved request signals a conflicting decision, which the worker can pass to a person. The API is for Claude Enterprise organizations only, and denying needs an Enterprise Admin API key with `write:spend_limits`.